**Correcting Claude Tag during an ongoing job**

Corrections in Claude Tag continue after an ongoing job has been handed over. When Claude surfaces something useful, say so in the thread and save the pattern. Do the same when Claude misses something. Corrections, kept through memory and channel instructions, are the means by which Claude learns how the team thinks.